A network error can leave a live check of an MCP OAuth credential without an answer, and so can a successful token refresh whose new access token was never tested. These are examples of cases where the probe can't determine whether the credential in a Managed Agents vault works, and the next step is to run the validation again. The Claude API's beta endpoint `POST /v1/vaults/{vault_id}/credentials/{credential_id}/mcp_oauth_validate` reports such an inconclusive result as `status: "unknown"`.